Most lines in a museum network's Claude cost export carry an exhibition code, but a handful are blank. The developer wonders whether to drop them as corrupt.

They should stay. In the Usage and Cost Analytics API's beta reports by project and project tag (header `analytics-usage-cost-2026-08-24`), some rows without a project or tag value are expected, and they come in two kinds.

Grouping the report by both project and project tag tells them apart. A row with no project ID has no tag value either. A row that has a project ID but lacks a tag value is the second kind. To see only the rows without a tag value, the developer can filter for usage with no value.

Reports that include chat and session tags are a separate case, handled by the troubleshooting guidance for a `null` `tags.claude_apps` value.